So that a teacher's plan shows the very scaffold students see, with the rationale for teachers next to it, the `k12-lesson-plan-creation` skill (anthropics/k12-teacher-skills) has the item registered in `shared` and retrieved through `from_shared`. This applies to the minimum of one visual scaffold that each social studies lesson places on the student page. A timeline qualifies, as does a `fill_table` evidence organizer or the excerpts shown in `source_card` blocks.